**A `404` caused by a missing header on organization webhook updates**

A `404` from the Claude API when updating an organization webhook endpoint can come from a missing beta header. The API treats such a request as though the operation did not exist at all, so the response looks like a call to an unknown route. The header to add on every request is `anthropic-beta: webhooks-2026-10-07`. If the `404` persists, the other known cause is that Anthropic has not yet turned this beta feature on for the organization. It is also not available with HIPAA readiness enabled.